# Reference card: the four `reason` values of an errored plugin scan

Each plugin version in the Claude Platform Plugins API can carry a `content_scan` object that reports the content scan of its files. When `content_scan.status` is `errored`, `reason` holds one of four values, and each one leads to a different action.

**`scan_invalid_archive`.** The scanner refused the version's archive or could not process it, so what the files say was never examined. A repeat scan will not change that. Fix the archive. One known cause is a pair of paths that differ only in letter case, such as `Read.md` and `read.md`.

**`scan_did_not_finish`.** Either the scan stopped short or its result is no longer available. Here a new scan is the remedy, which is the reverse of the previous entry. The Plugins API has no request that starts a scan. For an organization-owned plugin in a `manual` marketplace, uploading the same files as a new version produces one.

**`scan_unavailable`.** Two situations share this value: the scan could not run, or its result cannot be retrieved at the moment. Check which one applies before taking any other step, starting with another read of the version after a few minutes.

**`null`.** A compliance configuration blocked the scan. Customer-managed encryption keys and zero data retention are examples. As long as the configuration stays, no new scan can run, so store a new version, which goes unscanned and reads `content_scan: null`. Get a new scan after the configuration has been removed.

**Spelling.** Requests that send the `ce-plugins-2026-09-01` beta receive the string values with hyphens: `scan-invalid-archive`, `scan-did-not-finish` and `scan-unavailable`.